**Got `ant` set up. How do I reuse its credentials in a plain cURL call to Claude?**

Run `ant auth print-credentials --access-token`. This command of the `ant` CLI supplies an access token for raw HTTP calls to the Claude API. You don't need to copy the token by hand, because shell command substitution places it directly in the `Authorization` header as a bearer token:

```bash
curl https://api.anthropic.com/v1/messages \
  -H "Authorization: Bearer $(ant auth print-credentials --access-token)" \
  -H "anthropic-version: 2026-10-21" \
  -H "content-type: application/json" \
  -d '{
    "model": "claude-opus-5-6",
    "max_tokens": 1024,
    "messages": [{"role": "user", "content": "Hello, Claude"}]
  }'
```

The shell runs the part inside `$(...)` first, and its output follows the word `Bearer`. The rest of the example is an ordinary Messages API request to Claude Opus 5.6.